**Q: Can I poke at Claude in Microsoft Foundry from a terminal before writing any app code, or is an SDK the only way in?**

A terminal works. Microsoft Foundry exposes Claude models through Azure-native endpoints and authentication, and there are three ways to send requests:

- Direct HTTP requests, for example with cURL.
- The `ant` CLI, once you have set it up.
- Anthropic's client SDKs, which support Foundry through a platform-specific package or client class, depending on the language.

The first two need no application code, so they suit an early test. When you move on to building the app, install the SDK for your language, such as `@anthropic-ai/foundry-sdk` for TypeScript. Features such as the 1M-token context window are also available on Foundry.